**How the integration relates to the Claude app for Slack**

The Claude Code and Slack integration builds on a product that was already available, the Claude app for Slack. According to Anthropic's announcement of December 8, 2025, the new functionality expands on that existing app by allowing Claude to relay tasks to Claude Code on the web. The expansion launched in beta as a research preview.